**Q: New to this. The insurance ticket notebook in the Claude Cookbook draws a blue grid of numbers after each run. I figured the true labels run along the bottom. Is that right?**

It's the reverse. That grid is a confusion matrix, drawn with matplotlib by the Python function `plot_confusion_matrix(cm, labels)` in the Claude Cookbook guide "Classification with Claude" (May 19, 2024). Predicted labels are on the x-axis and true labels are on the y-axis:

```python
plt.xlabel("Predicted Labels")
plt.ylabel("True Labels")
plt.title("Confusion Matrix")
```

So each row is a ticket's real category, each column is what the classifier predicted, and the number in a cell counts those tickets. `cm` is the matrix computed by scikit-learn and `labels` is the list of category names. The plot shows which categories are being confused with each other, which helps you identify where the classifier struggles.